# Design note: rendering cut-off content blocks with the resumption beta

**Scope.** The cut-off behavior below applies to beta streams only in the Anthropic TypeScript SDK, with `resumption` enabled and the `resumption-2026-10-08` beta.

**Baseline.** A renderer built on a `MessageStream` typically draws live output from `text`, whose handler receives `textDelta` and `textSnapshot`, and from `inputJson`, whose handler receives `partialJson` and `jsonSnapshot`. A delta is the newly sent piece and a snapshot is the accumulated value. The renderer marks a block finished on `contentBlock`, which matches the `content_block_stop` SSE event, and marks the message finished on `message`, which matches `message_stop`. The `finalMessage` event is currently equivalent to `message` and fires after it.

**What changes.** A block that was cut off does not fire `contentBlock`. It fires `.on('incompleteContentBlock', (content: BetaIncompleteContentBlock) => …)` instead, and it leaves the message's `content` for `incomplete_content`.

**Decisions.**

1. Subscribe to both block events. A renderer that listens only for `contentBlock` receives no block event for a cut-off block.
2. Treat `finalText()` as fallible. It omits the cut-off block's text, and it rejects when no other text exists.
3. Prefer snapshots to appended deltas across a resumed turn. The response that resumes the turn repeats the block, but `text`, `thinking`, `inputJson` and `citation` do not fire for the repeated output. Their snapshots include it, so a view redrawn from `textSnapshot` contains the repeated text even though no delta announced it.
4. Check `incomplete_content` as well as `content` when inspecting a message that was cut off.